Claude Models on Google Cloud comes in two offerings, and each names Claude Opus 4.5 differently. Microsoft Foundry and Claude Platform on AWS share a shorter ID with no date.

| Platform | Claude Opus 4.5 model ID |
| :---- | :---- |
| Google Cloud (Google managed) | `claude-opus-4-5@20251101` |
| Google Cloud (Anthropic managed) | `claude-opus-4-5-20251101` |
| Microsoft Foundry | `claude-opus-4-5` |
| Claude Platform on AWS | `claude-opus-4-5` |

Claude Opus 4.5 is a deprecated model, with retirement set for January 22, 2027.